**Q: When I ask Shortcut to audit a big workbook, does it really split the job among several Claude instances?**

It does. Shortcut, the spreadsheet tool from Fundamental Research Labs, uses Claude in a multi-agent architecture that can run 10+ Claude sub-agents simultaneously, according to Anthropic's case study. A sub-agent here is a Claude agent spun off to handle part of the task. When a user asks for an audit of a complex workbook, sub-agents explore each sheet in parallel, similar to how Claude Code operates. For a ten-sheet financial model, that might mean six to ten agents at once, each analyzing a different tab for errors, structural issues, and missing data. They gather context and feed their findings back to a main agent.